Ibrahim maintains an enormous monorepo, and his git server can spend a quarter of an hour preparing the pack before it sends any data. Claude Code sessions on his self-hosted runners (public beta, Team and Enterprise plans) give up on the fetch first.

`CLAUDE_RUNNER_FETCH_SERVER_PROGRESS_CAP_MS` controls this. It sets how long, per attempt, a git fetch may wait for its first data while the server's own progress numbers keep rising. The default is `600000` milliseconds, so Ibrahim raises it to 20 minutes in the runner's environment:

```bash
export CLAUDE_RUNNER_FETCH_SERVER_PROGRESS_CAP_MS=1200000
```

He shouldn't use `0` or `off` hoping for an unlimited wait. Those values turn the wait off, and such a fetch is cut off after two minutes without data. Any other whole number is clamped to between `120000` and `1800000`, or 2 to 30 minutes. Claude Code v2.1.295 or later is required.